# Worked example: reading a workspace's storage and retention history

An engineer takes over a workspace and wants to know how its storage settings changed over time. She queries the Claude Compliance API at `GET /v1/compliance/activities`, filters on four values of `activity_types[]`, keeps the results whose `workspace_id` matches, and finds one activity of each type.

**First: `platform_workspace_external_storage_attached`.** External Storage was attached to the workspace, and `external_storage_id` gives its tagged ID. From the time the attach takes effect, that storage's bucket receives the prompts and completions Anthropic retains from the workspace.

**Second: `platform_workspace_inference_data_retention_enabled`.** The workspace's zero data retention override was enabled. The activity carries `workspace_id` and may carry a boolean `previous_value`.

**Third: `platform_workspace_inference_data_retention_disabled`.** The same override was disabled. This activity has `previous_value` set to `true`, and on the disabled type that field is the override state immediately before the change, so the override had been on. The field is optional and nullable, so another activity of this type might not supply it.

**Fourth: `platform_workspace_external_storage_detached`.** Its `external_storage_id` matches the ID from the first activity, so the storage attached earlier is the one that was detached from this `workspace_id`.

The fourth activity leaves a question open, because this type is recorded for more than one cause. An update may have cleared the workspace's storage, an update may have changed the workspace's storage, or the workspace may have been archived. To narrow it down, she runs another query for `platform_workspace_archived` and looks for her workspace's ID, then checks whether a later `platform_workspace_external_storage_attached` activity names a different `external_storage_id`.